**What is Snowflake's entry on the Claude Marketplace, exactly? I'm new to all this and only know the name.**

Snowflake appears on the Claude Marketplace under the label "AI Data Cloud," marked as powered by Claude. The listing describes Snowflake as a data and AI platform with three groups of users: developers, analysts and business teams. Those users turn to it for building AI applications, automating workflows and getting answers to questions from their data. The listing's one-line summary reads, "Put accurate, governed AI to work on your enterprise data." Claude's role, according to the listing, is to power Snowflake's AI tools, namely Snowflake CoCo, Snowflake CoWork and Cortex Agents, which work on an organization's governed enterprise data.